Teams on Claude Platform on AWS view their organization's Messages API rate limits with a SigV4-signed request built from AWS credentials. The command draws on five environment variables: `AWS_REGION`, `AWS_ACCESS_KEY_ID`, `AWS_SECRET_ACCESS_KEY`, `AWS_SESSION_TOKEN` and `ANTHROPIC_AWS_WORKSPACE_ID`. The signing string is `aws:amz:$AWS_REGION:aws-external-anthropic`. With these set, curl calls the beta List Organization Rate Limits endpoint at the path `/v1/organizations/rate_limits`:

```bash
curl https://aws-external-anthropic.$AWS_REGION.api.aws/v1/organizations/rate_limits \
    -H 'anthropic-version: 2026-10-21' \
    --aws-sigv4 "aws:amz:$AWS_REGION:aws-external-anthropic" \
    --user "$AWS_ACCESS_KEY_ID:$AWS_SECRET_ACCESS_KEY" \
    -H "x-amz-security-token: $AWS_SESSION_TOKEN" \
    -H "anthropic-workspace-id: $ANTHROPIC_AWS_WORKSPACE_ID"
```